Webex Meetings is a plugin listed in the Claude marketplace, at claude.com/marketplace/plugins/webex-meetings. Its listing describes it with the line "AI-powered workflows for Webex meetings" and includes an "Add to Claude" link, through which the plugin can be added to Claude. The same page names eight tools that deal with meetings, recordings and transcripts in Webex.